A freelance web developer in Fukuoka heard about Anthropic's Tokyo day for independent builders. She had two practical questions: what a seat cost, and how people got one.

For Code with Claude: Extended Tokyo, on 11 June 2026, in-person attendance was free. Admission was the real constraint. Anthropic said that space was limited and that, given the demand for in-person attendance at Code with Claude, invites to Extended were made to existing applicants. A place therefore came through an invite drawn from people who had already applied. For someone without an invite, Anthropic described another way to see the content: the event would not be livestreamed, but its sessions would be recorded and made publicly available after the event.